Whether Zoom Meeting SDK for Web code uses Promises or callbacks depends on which view it targets, and the way it listens for events follows the same split. Callback-style code that registers listeners with `inMeetingServiceListener()` belongs to Client View, the full-page UI. Code that awaits Promises and manages listeners with `on()`/`off()`, as below, belongs to the embeddable Component View.

```javascript
await client.startVideo();

client.on('active-speaker', (payload) => {
  console.log('Active speaker:', payload);
});
```